An appliance repair app shows Claude's answer beside the manual and highlights the paragraphs that support it. The developer currently guesses those paragraphs with fuzzy string matching, which often picks the wrong one.

The Claude Messages API reports the location directly. He sends the manual as a `search_result` content block, a citable piece of his own content, with one text block per paragraph in its `content` array and `citations.enabled` set to `true`. Each citation in the response has the type `search_result_location` and three fields that solve his problem:

- `start_block_index` gives the first cited block, counted from 0.
- `end_block_index` marks the exclusive end of the cited range.
- `cited_text` holds exactly the text of those blocks, joined together.

The app highlights `content[start_block_index:end_block_index]`, and that slice matches `cited_text`, so the fuzzy matcher can be removed.